Five Opus models can answer a Claude Messages API request without reasoning first: `claude-opus-5`, `claude-opus-4-8`, `claude-opus-4-7`, `claude-opus-4-6` and `claude-opus-4-5-20251101`. Three Sonnet models can as well: `claude-sonnet-5-5`, `claude-sonnet-5` and `claude-sonnet-4-6`. The Haiku entries are `claude-haiku-5-5` and `claude-haiku-4-5-20251001`. Together these ten make up the supported models for turning off thinking, and Claude Sonnet 5.6, which always thinks, is not among them.